To avoid being charged for the next billing cycle of a Claude Team plan, the organization cancels its Team plan subscription. That step, taken by an Owner or Primary Owner, is what prevents the upcoming charge. It doesn't cut off the team right away, since members retain access to Claude through the end of the billing cycle already under way.